A software testing service has Claude click and type through a customer's point-of-sale screens. It runs one deployment on the Claude API and another on Amazon Bedrock. After an upgrade to Claude Fable 5.2, only the Claude API deployment fails, with a 400 error.

The cause is the version of the computer use tool. Claude Fable 5.2 and Claude Mythos 5.2 support computer use through the `computer_toolset_20260801` toolset. A `tools` entry of type `computer_20251124`, the earlier tool, returns a 400 error on every platform except Amazon Bedrock.

On the Claude API, the team declares `computer_toolset_20260801` instead, drops the beta header, sends the entry with no `name` or display dimensions, and updates the agent loop for the toolset.

The Amazon Bedrock deployment can keep the earlier tool. With the InvokeModel API, it sends `computer-use-2025-11-24` in the `anthropic_beta` array of the request body.